Relighting, camera control, object removal and style transfer are ways of transforming media that already exists. The generative media platform fal gives these as examples, in its Claude Marketplace entry, of what its creative agent can apply when editing and refining assets, and it indicates that other transformations are offered too. That agent, powered by Claude, is fal Agent.